**Q: Checking my reading of the claude-quickstarts Slack Managed Agents bridge: if Anthropic sends a duplicate webhook while the first attempt is still being processed, the bridge answers 503 instead of 204. Is that intentional?**

Yes, that is deliberate. A duplicate Anthropic webhook (one with the same top-level `event.id`) that arrives while the first attempt is still running gets a 503, not a 204. Acknowledging it with a 204 would mark the event delivered while its outcome is still unknown. The first attempt could still throw, and then the reply would depend on a retry being processed. Since any non-2xx response triggers a retry, the 503 keeps the event open until the result is known.